The organization, and not the workspace, is the boundary that matters for protected health information (PHI) in this case. A company that handles PHI runs those workloads in a Claude Platform organization that never receives the feature, because isolating them in their own workspace falls short. It also never sends PHI to a workspace where the feature is on. The feature is the Enterprise Frontier Safeguards (EFS) beta, which a Business Associate Agreement (BAA) doesn't cover and which is not a HIPAA-eligible service.